A `workflow_run.error` event with `error.type: "max_workflow_runs_error"` and `workflow_run_id: null` reports a refused start in Claude Managed Agents (beta). The agent tried to begin a dynamic workflow run while the session already had its maximum number of runs open, which is 10 by default and includes idle runs. The server created no run, and the tool call the agent used to start it got an error.